**Q: Telemetry destinations in the `ant` CLI are beta-only, aren't they? I last looked around version 2.19.**

That changed soon after. Version 2.19.0 of Anthropic's `ant` CLI (2026-12-10) added the `delivery_health.traces` field to beta telemetry destinations. Six days later, version 2.21.0 (2026-12-16) added support for telemetry destinations outside beta, so from that release the CLI supports them without being limited to beta. Version 2.21.0 also added two caller types for Amazon Bedrock, IAM user and root user. Note that `delivery_health.traces` was announced for the beta telemetry destinations specifically.